**Q: Turning on Ultracode in Claude Code locks you to xhigh effort, right?**

Not since version 2.1.284. That release of Claude Code turned Ultracode into its own toggle in `/effort`, so it no longer forces xhigh effort and stays on at any effort level. Inside `/effort` you switch it with Tab, or you use the command form:

```
/effort ultracode [on|off]
```

The VS Code side changed in the same release. An Ultracode on/off switch under the Effort slider replaced the slider's Ultracode stop, and the model pill shows "· Ultracode" at any effort level.